Specialized conversations are the destinations in a Claude support chatbot that routes by intent. Each one carries its own set of tools and its own system prompts. Customer queries reach them by way of a decision tree, which sends a query through the intent classifier (the component that routes the initial customer query) and then on to the fitting conversation. This design is meant for chatbots with incredibly varied tasks, and its additional call to Claude can increase latency.